A user who starts a new Claude Code session and finds nothing from the previous conversation is seeing intended behavior: the context window starts fresh because sessions are independent. To make a rule or convention available in every session, the user writes it in the CLAUDE.md file. Learnings that Claude saves on its own, such as preferences, can persist between sessions through the feature called auto memory.